Shared Claude Cowork plugins can go stale quietly. The countermeasure is to look periodically at which plugins are installed, which ones people really use, and which are out of date. Retire anything nobody runs, and make amendments where users have spotted possible improvements. Once a quarter is a sensible cadence to begin with. Scheduling this recurring check is known as setting a review rhythm.